**A laptop with our worker's config went missing. Who decides whether the key is burned?**

*It may have held `ANTHROPIC_ENVIRONMENT_KEY` for our self-hosted Claude Managed Agents (beta) setup. Can support tell us if it's been compromised?*

You decide, because Anthropic can't. It is able to detect anomalous usage patterns, but it has no way of knowing that your key was compromised. A lost laptop is reason enough to suspect a leak, so revoke the key and generate a replacement immediately.

`ANTHROPIC_ENVIRONMENT_KEY` is the environment service key: it authorizes polling your environment's work queue and submitting results back to sessions. Put the new one in a secrets manager, and keep it out of environment files and sandbox images.